Before launch, the ops lead at a greenhouse-automation company asks for a list of every secret that the new agent setup needs. The agent's scripts will run on the company's own machines.

That setup is a Claude Managed Agents self-hosted sandbox (`config.type: "self_hosted"`), and it involves three credentials:

- `ANTHROPIC_ENVIRONMENT_KEY` opens one environment's work queue, which the company's worker polls for jobs.
- `ANTHROPIC_WEBHOOK_SIGNING_KEY` verifies webhook signatures. It belongs on the list only if webhooks wake the worker.
- The work-item `secret` (`ANTHROPIC_WORK_SECRET`) covers a single session and arrives from Anthropic on the claimed work item.

The list differs on two platforms, where Console-generated environment keys don't work. On Claude Platform on AWS, the worker uses AWS IAM (SigV4) or an AWS-Console-generated API key. On Claude Models on Google Cloud (Anthropic managed), it uses Google Cloud credentials.